**Q: For a numeric plugin setting like `max_size`, a range comparison alone is all the validation the plugin-dev guide uses, correct?**

It uses two steps, and the range comparison comes second. The parsing guide in plugin-dev's plugin-settings skill (anthropics/claude-plugins-official) first confirms that the value from a `.claude/plugin-name.local.md` file is a number, using the regex `^[0-9]+$`. Only after that does it compare with `-lt` and `-gt`:

```bash
FRONTMATTER=$(sed -n '/^---$/,/^---$/{ /^---$/d; p; }' "$FILE")
MAX_SIZE=$(echo "$FRONTMATTER" | grep '^max_size:' | sed 's/max_size: *//')

if ! [[ "$MAX_SIZE" =~ ^[0-9]+$ ]]; then
  echo "max_size must be a number" >&2
  exit 1
fi

if [[ $MAX_SIZE -lt 1 ]] || [[ $MAX_SIZE -gt 10000000 ]]; then
  echo "max_size out of range (1-10000000)" >&2
  exit 1
fi
```

The range 1 to 10000000 is the guide's example. Failing either check prints an error to stderr and exits with status 1.